To have the Claude API drop mismatched thinking blocks on Claude Haiku 5.5 (the `drop_block` mode of preserved thinking), the request has to use adaptive thinking:

```
thinking: {"type": "adaptive"}
```

That is the only thinking type with which `block_binding` functions on this model. A harness that switches to `{"type": "disabled"}` for some turns, which Claude Haiku 5.5 permits at effort `high` or lower, gives up `drop_block` on those turns and receives a 400 if it still sends `block_binding`.